After every round of tool results in a long agent loop, a harness can repeat the instruction that asks Claude to batch independent tool calls and run them in parallel. This repeated placement is the recommended approach for Claude Fable 5.1. The vehicle for the reminder is a turn-scoped system message. A loop with ten rounds of tool results on Claude Fable 5.1 would therefore send the parallel-calls instruction following each of those ten rounds.